**Q: Which limits should a merchant-side commerce agent be checked against?**

Anthropic's guide to the anatomy of effective commerce agents names four caps for the merchant agent, the business-facing agent that manages things like pricing, inventory, and campaigns: price movement, discount depth, restock size, and campaign budget. Alongside those caps is a list of protected fields that no change may touch. The checks work the same way as the guide's purchase caps for shoppers. Each limit is enforced in code on the resulting state, what things would look like after the change, rather than on the individual request.